**Python example: a self-hosted worker with custom memory settings**

*Could someone show a complete Python worker for Managed Agents that syncs memory at most every 10 seconds and logs deletions without making them?*

This `EnvironmentWorker` for Claude Managed Agents (beta) does both:

```python
import asyncio
import contextlib
import os
import signal
from anthropic import AsyncAnthropic
from anthropic.lib.environments import EnvironmentWorker


async def main() -> None:
    environment_key = os.environ["ANTHROPIC_ENVIRONMENT_KEY"]
    environment_id = os.environ["ANTHROPIC_ENVIRONMENT_ID"]
    async with AsyncAnthropic(auth_token=environment_key) as client:
        worker = EnvironmentWorker(
            client,
            environment_id=environment_id,
            environment_key=environment_key,
            workdir="/workspace",
            memory_sync_interval=10,  # seconds
            memory_sync_deletions="log_only",
        )
        task = asyncio.create_task(worker.run())
        loop = asyncio.get_running_loop()
        for signum in (signal.SIGINT, signal.SIGTERM):
            loop.add_signal_handler(signum, task.cancel)
        with contextlib.suppress(asyncio.CancelledError):
            await task


asyncio.run(main())
```

Set both environment variables first, and make sure the working directory `/workspace` exists before the worker starts. The environment key serves as the client's `auth_token` and is also passed to the worker. On `SIGINT` or `SIGTERM`, the handlers cancel the task running `worker.run()`.